# How Thinking Blocks Are Bound on Claude Opus 5.6

A thinking block holds the model's reasoning in a response, and applications send it back as part of the conversation history on later turns. On Claude Opus 5.6 (`claude-opus-5-6`), a block is tied to three things: its conversation, its model and its account. Breaking the first tie produces an error. Breaking either of the others causes the API to drop the block.

## The conversation

When a thinking block comes back, the API verifies that the system prompt, the tools and the messages preceding it are unchanged. A Messages API request to Claude Opus 5.6 that fails this check returns, by default, a 400 error saying that the block is "bound to a different conversation". Claude Opus 5.5 might accept the identical request.

Two less obvious changes can also fail the check: omitting an empty thinking block from the history, and a change in the tool list of an MCP server. Revisions to a system prompt or to tools therefore belong in new conversations.

## The model

Blocks written by Claude Opus 5.5 carry over to several other models. Those written by Claude Opus 5.6 do not, and the API removes them from requests addressed to another model. An application should still send the full history, because Claude Opus 5.6 can then read its own blocks if the conversation returns to it.

## The account

Claude Opus 5.5 places no account restriction on its blocks. A Claude Opus 5.6 block works only in the account that produced it or in a linked account, and the API drops it anywhere else. On the Claude API, an account means an organization. A team that spreads traffic across several accounts should continue every conversation in the one where it began.